**Q: The ip-legal setup interview caps questions per turn. A single question with several sub-bullets counts as one, right?**

It doesn't. In the cold-start-interview skill of the ip-legal plugin (Anthropic's claude-for-legal repository), the rule "Never ask more than 2-3 questions in one turn" means 2-3 answerable prompts, and subparts are counted. One question with 5 subparts is 5 questions, so it exceeds the limit by itself. The skill gives Claude a practical test: can the user answer without scrolling? If the questions don't fit on one screen, the batch is too large. Where possible, the skill prefers structured tap-through questions, since those require neither scrolling nor typing.